**Q: I keep seeing Claude Code settings labeled "User", "Local" or "Any file". I assumed there was just one settings file. What do those labels mean?**

Claude Code reads settings from several files, and a key's scope tells you which of them it can go in:

- `User` is `~/.claude/settings.json`.
- `Project` is `.claude/settings.json`.
- `Local` is `.claude/settings.local.json`.
- `Managed` is what your organization deploys.

A key marked `Any file` can go in all four of those places. `Global config` is a separate label: it means the key is kept in `~/.claude.json` instead of a settings file. For example, `env` is an `Any file` key, `disableSideloadFlags` is `Managed` only, and `externalEditorContext` is a `Global config` key.